Moving an agent from an Anthropic-run container to your own servers also moves a list of security chores to your team. Outbound traffic stays open until you limit it, the container needs hardening, the process that executes tools needs minimal permissions, logs need retention and redaction rules, and `ANTHROPIC_ENVIRONMENT_KEY` needs safekeeping and rotation. Where agents run code you don't trust, each trust boundary gets a dedicated workspace with a dedicated environment. This division of labor comes with `config.type: "self_hosted"`, the self-hosted sandbox mode of Claude Managed Agents.